`quickdesign_spy_search_brands` is a QuickDesign MCP tool that searches the Spy Brands library, QuickDesign's competitor ad library, by name. Its matching is diacritic-insensitive and prefix/suffix-tolerant, and its cost is 0. Among the 10 entries in the quickdesign skill's MCP tool table, it is the only one that does not carry the "(Phase 2)" label.